**How to predict whether your next message strips thinking and breaks the prompt cache**

Before you send a Claude API request whose history includes thinking blocks (Claude's reasoning from earlier responses), three checks tell you what happens to the prompt cache. They assume that you haven't changed the model's default with thinking block clearing.

1. **Look up the model.** Stripping applies to models that keep only the turn in progress: Claude Haiku 4.5 and, on platforms that still serve them, Claude Sonnet 4.5, Claude Opus 4.1, Claude Opus 4 and Claude Sonnet 4. Models such as Claude Haiku 5.5 and Claude Opus 4.5 keep thinking from all earlier turns by default, so the next two checks don't apply to them, although a model switch or a history edit can still drop a block.

2. **Inspect the user message you're adding.** A message that carries a `tool_result` leaves the thinking blocks alone, so the requests inside a tool loop strip nothing. Any user message that isn't a tool result, such as a person typing "And for next week?", is the trigger.

3. **Find the earliest thinking block.** Once triggered, Claude Haiku 4.5 discards all the earlier thinking blocks, and cached messages miss from the first discarded block to the end. In a turn where Claude thought, called a tool, thought again and answered, the thinking before the call goes along with the thinking before the answer. The miss therefore starts ahead of the tool call, even if you set a cache breakpoint (a `cache_control` marker) on the `tool_result` just after it.

Interleaved thinking places blocks between tool calls, so a strip there can invalidate more of the cache. Stripped blocks from earlier turns use none of the context window and aren't billed.